The finance partner for a retailer's technology division wants the data science team to have more room for Claude spending than the customer support team. A single cap for the whole company treats both teams alike, and setting numbers one employee at a time is slow.

If the retailer is on an Enterprise plan, spend limits can also be set at the group level, alongside the organization-wide monthly limit that Owners and Primary Owners configure in Organization settings > Usage. Group limits let the two teams carry separate budgets. On a seat-based Enterprise plan, the organization-wide limit still controls total usage credit spend across the company, regardless of individual or seat limits. The Claude Help Center article "Manage groups and group spend limits on Enterprise plans" covers the group setup.